**Coding agents from 2025 to 2026: a timeline from Anthropic's 2026 Agentic Coding Trends Report**

The foreword of Anthropic's 2026 Agentic Coding Trends Report, titled "From assistance to collaboration," describes a short history of coding agents, meaning AI systems that carry out software development work. Its first two stages look back, and its third is a forecast.

**A few years before the report.** Engineers wrote every line of code themselves. The report uses this as the baseline against which it measures the change in the engineer's job.

**2025.** According to the foreword, this was the year coding agents moved from experimental tools to production systems, shipping real features to real customers. Engineering teams discovered that AI could take on entire implementation workflows. The report lists four parts of that work:

- writing tests
- debugging failures
- generating documentation
- navigating increasingly complex codebases

**2026, as Anthropic predicted it.** Anthropic forecast gains extending far beyond incremental improvements to existing tools or models. One expectation concerned the agents: single agents would become coordinated teams of agents. A second concerned time and effort, and was worded as a possibility: tasks that took hours or days may be completed with minimal human intervention. A third concerned people. The same engineers who once wrote every line would, Anthropic predicted, increasingly orchestrate long-running systems of agents. Those systems would handle implementation details, leaving the engineers to focus on architecture and strategy.

The 2025 entry is Anthropic's account of what had already happened when the report was written, while the 2026 entry records what Anthropic expected at that time.